**Q: Do I have to type the exact words "catalyst calendar" to invoke the catalyst-calendar skill?**

No, that is only one of six trigger phrases. The description of the catalyst-calendar skill, in the equity-research plugin of the anthropics/financial-services repository, lists all of them: "catalyst calendar", "upcoming events", "what's coming up", "earnings calendar", "event calendar" and "catalyst tracker". A request such as "what's coming up for my coverage this month?" therefore contains a listed trigger, and so does a request for an earnings calendar. The skill those phrases call up builds and maintains a calendar of upcoming market-relevant events for a group of covered companies.